Child threads are the context-isolated event streams in which delegated agents work during a Claude Managed Agents (beta) session, and a session holds 25 of them at once. That cap decides between the two delegation styles. A roster (`subagents.predefined_agents`) facing more than 25 pieces would have to process them in batches. A task of that size therefore always calls for a dynamic workflow run, where the agent writes a program that runs many agents in phases in the background. Workflow runs need the `multiagent_20261001` type, which is not accepted on Amazon Bedrock.